A backend developer notices an odd split in Claude Code's auto mode, where a classifier reviews tool calls instead of prompting her. Pushes to her own repository go through, yet writes to the team's cloud bucket are blocked.

The explanation lies in the trust slots of `autoMode.environment`, which name what the classifier treats as inside the boundary. There are six: Trusted repo, Source control, Trusted internal domains, Trusted cloud buckets, Key internal services, and Internal package registry. The repo and source-control entries default to the working repository and its configured remotes, which is why her pushes work. The other four default to `None configured`, so nothing else is trusted until someone adds it. She fills two of them in `~/.claude/settings.json`:

```json
{
  "autoMode": {
    "environment": [
      "$defaults",
      "Trusted cloud buckets: gs://acme-ml-datasets",
      "Trusted internal domains: api.internal.example.com"
    ]
  }
}
```